Anthropic's Global-MMLU table for Claude lists English plus 14 other languages: Spanish, Portuguese (Brazil), Italian, French, Indonesian, German, Arabic, Chinese (Simplified), Korean, Japanese, Hindi, Bengali, Swahili and Yoruba. Global-MMLU is a version of the MMLU test set extended to 42 languages, so the table shows a subset. Four models have a column in it: Claude Fable 5.2, Claude Opus 5.6, Claude Sonnet 5.6 and Claude Haiku 5.5.